Tomás administers an IPv6-only office network that translates traffic to IPv4 under its own prefix. He has blocked `10.0.0.0/8` for sandboxed tools and asks whether an IPv6 answer that hides a 10.x address would slip past. Anthropic Sandbox Runtime (srt) applies its resolved-address check, which screens what an allowed hostname resolves to, by looking inside some IPv6 forms. IPv4-mapped, IPv4-compatible and IPv4-translated addresses, the NAT64 well-known prefix `64:ff9b::/96` and 6to4 (`2002::/16`) are judged by the IPv4 address they embed. The local-use NAT64 prefix `64:ff9b:1::/48` and network-specific prefixes like his are not decoded, since RFC 6052 allows the IPv4 in several positions and the layout cannot be recognised from the address alone. On such a network Tomás must list his prefix's translation of each denied range himself, for example `<prefix>::a00:0/104` for `10.0.0.0/8`.